To tell members which colleague inside the company can help them with Claude, a Claude Enterprise organization uses the internal help contact setting. Deciding who is allowed to reach the human support team at Anthropic is a different job, and it belongs to another setting, named Support contacts. The first concerns help from within the organization, and the second concerns access to Anthropic's staff.